An assistant principal opens a scoring spreadsheet for AI-generated lessons and finds a column filled with single letters. She wants to know what they mean so that she can sort the results by type. The file is one of the rubric CSVs from the GitHub repository anthropics/k12-teacher-skills, developed by Learning Commons and Anthropic, and the column is the `Bucket` field.

`Bucket` records the top-level category of each criterion and takes one of four values:

- `P` stands for Pedagogy.
- `R` stands for Rigor.
- `O` stands for Output/Formatting.
- `M` stands for Model Scaffolding.

All criteria fall into one of these four buckets, which reflect two paired goals, quality and usability. Grouping rows by `Bucket` lets the assistant principal view, for instance, the Rigor criteria apart from the Output/Formatting criteria.